Greg coaches high school soccer and teaches physics, and he is looking for a way to explain to his class why letting an AI write up every lab leaves them weaker. Warnings about rules have not landed.

The AI Fluency for Students course on Claude Academy puts it in terms he already uses: AI should act as a coach or tutor, not a substitute player. The student stays in the driver's seat while the AI challenges and supports them. The aim is to use AI in ways that strengthen knowledge and critical thinking rather than weaken them. In Greg's classroom, a student using Claude or another assistant as a coach does the lab analysis personally and asks the AI to pose questions, check understanding and supply practice problems. A student who has the AI produce the write-up has sent in a substitute.